**Credential files and feed caches protected by srt on Windows**

The profile read grant in the Windows (alpha) support of Anthropic Sandbox Runtime (srt) lists these credential files as protected paths, never granted and denied to the sandbox group: `.git-credentials`, `.netrc`, `_netrc`, `.pypirc`, `.vault-token`, `.terraformrc`, `.cargo\credentials`, `.cargo\credentials.toml`, `.config\git\credentials`, `.gradle\enterprise\keys.properties` and `.gradle\develocity\keys.properties`. Two feed sign-in caches are protected in the same way: `%LOCALAPPDATA%\.IdentityService` and `%LOCALAPPDATA%\MicrosoftCredentialProvider`.